Gatekeeper agents at Cyera check tickets for errors before a ticket is allowed into Asana. Joe Tustin, Cyera's Principal Technologist for Applied AI, described them in Anthropic's Q&A about how the company uses Claude. He had noticed that for the design team, people were not attaching their Figma files, so a ticket that should have been easy went back and forth four times over a missing URL.